Whenever business is slow, the Go metrics exporter of a car-auction listing service logs a time-parsing error. It computes the longest wait for jobs on Claude Managed Agents (beta) with self-hosted workers, using `oldest_queued_at` from `GET /v1/environments/{environment_id}/work/stats`.

The field is the right choice. It holds the timestamp of the oldest item still in the queue, whether that item is unclaimed or claimed but not yet acknowledged, so it shows how long that item has waited. The bug is the empty case. With no such item, the JSON value is `null`, and each SDK surfaces it in its own way:

| SDK | Empty value |
| --- | --- |
| Go | `""` |
| Python, Rust | `None` |
| Ruby | `nil` |
| Java | `Optional.empty()` |

In Go the field is named `OldestQueuedAt`, so the exporter should test it for `""` before parsing and treat that as nothing waiting.